A startup's site builder lets café owners describe their business and receive a landing page with illustrations from Claude Opus 5.6. The pages work, but they look plain, and the developer wants something owners would be proud to publish.

On visual tasks, including artifacts, webpages and 3D scenes, Claude Opus 5.6 keeps things simple unless it is asked for more. A very short prompt made a large difference in Anthropic's testing. Put it in the `user` message that requests the work:

```text
Make visuals look better.
```

Most visuals improved with this line, and illustrations and graphics gained the most. The improvement has a cost: output tokens rose by about 15–40 percent, and requests took considerably longer. The developer might therefore append the line for final pages and omit it for quick drafts where waiting matters more than polish.